A logistics software vendor deploys its dispatch assistant wherever each customer already buys cloud services: some on AWS, some on Google Cloud, some on Microsoft. The backend developer wrote a loop that resends declined requests to a second Claude model, and asks whether the approach holds beyond the direct API.

It does. Retrying a refused request on another model, where application code sees `stop_reason: "refusal"` and tries the next model, has stable status on all of these platforms:

- Claude API
- Amazon Bedrock
- Amazon Bedrock (bedrock-runtime)
- Claude Platform on AWS
- Claude Models on Google Cloud (Anthropic managed)
- Claude Models on Google Cloud (Google managed)
- Microsoft Foundry

Both Bedrock variants and both Google Cloud variants are included, so the vendor can plan on this retry approach for customers on any of the seven.